**The Claude Tag GitLab connector is API-only**

The GitLab connector in Claude Tag is API-only. Its token authenticates requests to the GitLab API and does not authenticate git. As a result, two operations fail over HTTPS even with the connector in place: cloning a private project, and pushing to any project. To clone a repository into the session workspace, the repository has to be connected through GitHub instead.